Summarizing a long Claude API conversation on the server is not free. When compaction runs its summarize-and-continue edit, the call that writes the summary is charged the same way as an ordinary request, and that charge offsets part of any savings from the shorter history. A developer who wants to see this call in the usage data finds it under `usage.iterations`.